`agents.update`, called in Ruby as `client.beta.agents.update` in the beta namespace, can replace the system prompt of a Claude Managed Agents agent. The agent's ID goes first. The agent's `version` is passed as a keyword alongside the field being changed, here `system_:`, spelled with a trailing underscore. Because a change creates a new version, the `version` on the returned object is the new one.

```ruby
updated_agent = client.beta.agents.update(
  agent.id,
  version: agent.version,
  system_: "You are a helpful coding agent. Always write tests."
)
puts "New version: #{updated_agent.version}"
```